**Q: I'm new to product work and my lead wants a metrics review. What will the document from Anthropic's metrics-review skill actually contain?**

The review defined by the metrics-review skill, in Anthropic's Product Management plugin, has seven parts in this order:

1. Summary
2. Metric Scorecard
3. Trend Analysis
4. Bright Spots
5. Areas of Concern
6. Recommended Actions
7. Context and Caveats

The Summary is kept to 2-3 sentences and covers overall product health, the most notable changes and the key callout. The Metric Scorecard follows as a table built for quick scanning. After it, the remaining five parts explain what changed and why, what is going well, what needs attention, which next steps to take, and what limits the data.